The head of engineering at a ticket-resale startup wants a place to store event data that can feed both live dashboards and a new AI feature, and nobody on her small team has time to run database servers. Looking through the Claude Marketplace, she finds ClickHouse Cloud, which is listed there as an "Analytical Database" that is "Powered by Claude".

ClickHouse Cloud is a fully managed analytical database, which addresses her staffing problem because the database is run as a service. Its listing describes it as serving "AI applications and real-time analytics, fully managed, with sub-second query performance at any scale." That covers her two workloads, the AI feature and the dashboards. The sub-second figure and the phrase "at any scale" are the listing's own claims about the product.